"What's open" and "Client relationship" are two headings in the handoff memo template of `/semester-handoff`, a skill in Anthropic's legal-clinic plugin. "What's open" covers pending decisions, research gaps and open communications. "Client relationship" records how often the student was in touch and whether by phone, email or in person. It also records relationship context, such as language preference, trust-building notes and circumstances that affect scheduling, plus upcoming planned contact or appointments.